# Code review: a rate-limit query for Google Cloud (Anthropic managed)

A teammate submitted this curl command to call the Claude API's beta List Workspace Rate Limits endpoint on Google Cloud (Anthropic managed):

```bash
curl https://claude.googleapis.com/v1/organizations/workspaces/$WORKSPACE_ID/rate_limits \
    -H 'anthropic-version: 2026-10-21' \
    -H "Authorization: Bearer $ANTHROPIC_API_KEY"
```

**The URL is missing its prefix.** The hostname `claude.googleapis.com` is right, but on this platform the standard path `/v1/organizations/workspaces/{workspace_id}/rate_limits` does not come straight after it. It follows `/v1/projects/$ANTHROPIC_GOOGLE_CLOUD_PROJECT/locations/global/claudeOrganization/invoke`, a prefix made of the Google Cloud project, the location `global`, and the segments `claudeOrganization/invoke`.

**The bearer token is the wrong credential.** An Anthropic API key goes in the `Authorization` header at `api.anthropic.com`. On Google Cloud (Anthropic managed), the header keeps its `Bearer` form but holds an access token from gcloud application default credentials, printed by `gcloud auth application-default print-access-token`. The two headers look alike, so this is easy to miss when a command is copied between platforms.

**The version header can stay.** The value `anthropic-version: 2026-10-21` is what the reference requests send on Google Cloud, on Claude Platform on AWS and at `api.anthropic.com` alike.

The corrected command is:

```bash
curl https://claude.googleapis.com/v1/projects/$ANTHROPIC_GOOGLE_CLOUD_PROJECT/locations/global/claudeOrganization/invoke/v1/organizations/workspaces/$WORKSPACE_ID/rate_limits \
    -H 'anthropic-version: 2026-10-21' \
    -H "Authorization: Bearer $(gcloud auth application-default print-access-token)"
```

The double quotes around the `Authorization` header let the shell run the gcloud command and insert its output. The script now reads two variables, `ANTHROPIC_GOOGLE_CLOUD_PROJECT` and `WORKSPACE_ID`, and no longer uses `ANTHROPIC_API_KEY`.